A support tool for an appliance maker answers technicians' questions from a large pile of product manuals. The same kinds of questions arrive every day, the agent works through the raw manuals each time, and the bill keeps climbing.

The knowledge wiki quickstart for Claude Managed Agents (beta) addresses this pattern of a fixed set of documents and repeated questions. It distills a document corpus once into a knowledge wiki. It then answers repeated questions from that wiki at a fraction of the cost. For this tool, the manuals are the corpus to distill, and the technicians' daily questions are answered from the resulting wiki.

The developer can find the quickstart in the `anthropics/claude-quickstarts` GitHub repository, in the `managed-agents/knowledge-wiki` directory.